Sixteen thousand is the default `max_tokens` value when Anthropic's Python example requests a sublease summary, and the default `model` is `claude-opus-5-6`, meaning Claude Opus 5.6. Both values are passed on, together with a system role and the user prompt, and the summary is then picked from the response's content blocks by type. The SDK method that carries all of this is `client.messages.create()`, where `client` comes from `anthropic.Anthropic()` and `prompt` holds the instructions and document:

```python
response = client.messages.create(
    model=model,
    max_tokens=max_tokens,
    system="You are a legal analyst specializing in real estate law, known for highly accurate and detailed summaries of sublease agreements.",
    messages=[
        {"role": "user", "content": prompt},
    ],
)

return next(block.text for block in response.content if block.type == "text")
```